**I only administer our `cma` namespace, and the server is one release behind. Can I migrate the self-hosted Claude Managed Agents sandboxes on GKE to the new Agent Sandbox API myself?**

Not yet, for two reasons. The move from `v1alpha1` to `v1beta1` needs cluster administrator rights, and it needs a server that already runs the latest release.

Once those are settled, check the remaining requirements:

* You have that latest release's archive, and its images are pushed.
* Your Helm is either Helm 3 or Helm 4.1.1 or later. Helm 4 versions before 4.1.1 don't qualify.
* Any automated sync, such as Argo CD's, is turned off until its source matches your changes.